An IT administrator can remove two things from Claude Desktop on a managed computer with one setting: the app's developer tools and the option for installing an unpacked desktop extension (a local MCP server). Doing so leaves any previously installed unpacked extensions running. The setting is a device key, installed in a macOS configuration profile or under `HKEY_LOCAL_MACHINE` in the Windows registry, and its name is `developerModeEnabled`, given the value `false`.